**Are the 600- and 1800-second limits in the async tool loop fixed by the API?**

*I copied both numbers from Anthropic's tutorial thinking they were required values.*

Both are choices that the tutorial program made, and you can change them. The Python version for the Claude Messages API defines:

```python
MAX_WAIT_SECONDS = 600
MAX_IDLE_SECONDS = 1800
```

`MAX_WAIT_SECONDS` caps a single wait, and it's passed as `max_wait_seconds` in the declaration of the `wait_20261101` tool. `MAX_IDLE_SECONDS` is how long the loop waits for a background call after Claude ends its turn while that call is running.

Set the idle limit longer than your slowest tool takes. If nothing finishes within it, the loop ends, and the cleanup stops the unfinished work and records it as `failed`.